**Two ways to get fast responses on the Anthropic-managed Google Cloud provider**

For a non-interactive Claude Code run on Claude Models on Google Cloud (Anthropic managed), fast mode (more speed at a higher per-token rate) is requested on the command line, with Fable 5.2 or with Opus 5.5 or later:

```bash
claude -p "Summarize this project" --model claude-opus-5-5 --settings '{"fastMode": true}'
```

Interactive work needs the mode enabled anew every session, and a session whose model lacks fast mode on this provider lands on Opus 5.5 when that happens. The command for it is `/fast`. Both routes need Claude Code v2.1.352 or newer (v2.1.354 with Opus 5.6).